# Code review: a Claude Code build script

A teammate submitted this script, which calls the Claude Code CLI in print mode (`-p`, which runs a query and exits).

```bash
# Step 1: dispatch the build
claude -p "Run the build" --environment ccpool_abc123 --correlation-id build-4821

# Step 2: local summary, run by many users
claude -p --exclude-dynamic-system-prompt-sections \
  --system-prompt-file ./prompt.txt "Summarize the changes"

# Step 3: local cleanup
claude -p "Tidy the repo" --disallowedTools "Bash(rm *)"
```

**Step 1 is well formed, but state its minimum version.** `--environment` creates a new cloud session on the self-hosted environment whose ID follows, and such IDs start with `ccpool_`. It works from v2.1.224. `--correlation-id` hands its value to the `spawn-runner` hook as `CLAUDE_RUNNER_CORRELATION_ID`, is used together with `--environment`, and needs v2.1.328 or later, so this line needs v2.1.328. Add flags to it with care, since `--environment` rejects some combinations.

**Step 2 contains a flag that does nothing.** `--exclude-dynamic-system-prompt-sections` shifts per-user context, such as the auto memory location, from the system prompt into the first user message, which improves prompt-cache reuse across users and machines running the same task. It applies only with the default system prompt. Setting `--system-prompt-file` or `--system-prompt` makes Claude Code ignore it, so remove one of the two flags.

**Step 3 may restrict less than intended.** `--disallowedTools` sets deny rules for a session running on the machine where it starts. The scoped rule `Bash(rm *)` keeps Bash available and denies only calls that match as written. A bare tool name, such as `"Edit"`, removes the tool from Claude's context. `"mcp__*"` removes every MCP tool and `"*"` removes every tool, although `EndConversation` stays while any other tool remains.